Losing a prompt cache hit and invalidating thinking blocks are separate outcomes in the Claude API. On models with preserved thinking, edits to tools or the system prompt can lead to a 400 error when later thinking blocks are sent back. Two adjustments keep the blocks valid even if they cost the cache: a new effort level, and a new `tool_choice` (written `ToolChoice` in the Go and C# SDKs, `toolChoice` in PHP and Java).